**Q: If I append `--version` to my full `srt-proxy` command line, it won't open descriptors or bind a port, will it?**

It won't. For `srt-proxy`, part of Anthropic's Sandbox Runtime, `--version` given anywhere on the command line is all that happens. No other flag is read or checked, no descriptor is opened and nothing is bound. The program prints one line on stdout and exits 0:

```
srt-proxy <version>
```

Here `<version>` is the package version, such as `1.2.3`. The output differs if you use the subcommand spelling. `srt proxy --version` is answered by `srt` itself, which prints the version alone, without the `srt-proxy` prefix. A script that parses the line should account for which form it calls.